**`resources` works the same in cloud and self-hosted environments**

`resources` (`Resources` in the C# and Go SDKs) is where memory stores are listed when you create a Claude Managed Agents session, a beta feature on the Claude API. It accepts up to 8 memory stores per session, and it is used identically whether the environment is cloud or self-hosted. The environments differ in who puts the files in the sandbox. In the cloud, Anthropic's infrastructure does so. On a self-hosted environment, your worker downloads every listed store and syncs the agent's changes back.